**Our internal MCP tool sometimes dumps an enormous payload, well past 8 MiB. I assumed the agent would just get the first chunk of it, cut off at the limit. We run self-hosted Claude Managed Agents. Is that how it works?**

No, the model gets none of that payload. On a self-hosted Claude Managed Agents server, a response from a Model Context Protocol (MCP) server that exceeds 8 MiB is refused, and the model reads an error instead of the tool's result. Shortening does exist, but it applies to long results that the server accepts. If the agent needs data from that tool, the MCP server's response has to stay within 8 MiB.